SDK spans are the OpenTelemetry spans that the Claude SDK produces in your client, and they go directly from your environment to your exporter. Once span data is delivered, the service that you chose holds it, outside Anthropic. From then on, that service's retention and access controls govern the data.